**In a browser `file_upload` call, whose filesystem do the paths refer to? And what if that machine doesn't have my files?**

They refer to the executor's filesystem, the executor being what runs Claude's browser use tool calls. An input like `"paths": ["/home/user/uploads/summary.pdf"]` suits deployments where it can read your application's files directly. Where it can't, use `document_ids`, which identify files your application has staged for the browser. A call may include `paths`, `document_ids`, or both, and needs at least one.

The meaning of a document ID is yours to define. Limit what IDs can resolve to just as you limit paths: only files staged for the current task. `file_upload` is off by default in `browser_toolset_20260801`.